An operations engineer has built an agent with Managed Agents on Claude Platform to tidy up stale tickets in an IT helpdesk queue. The chores are trivial, and she wants the agent to act without deliberating first. She remembers a setting from a direct API call that skipped Claude's reasoning, and she can't find it for her agent.

The setting isn't there. Turning off thinking, so that Claude answers with no reasoning first, is available only on the Messages API, where `thinking.type` is set to a value the model accepts. In Managed Agents thinking is always on. The alternative is to lower effort on the agent's model. Lower effort is the way to get faster or cheaper responses, and Claude can still think when an unusually hard ticket turns up.